**Acceptance criteria in the write-spec skill**

Anthropic's product-management plugin, published in the GitHub repository anthropics/knowledge-work-plugins, includes a skill called write-spec for writing a feature specification or product requirements document (PRD). Each requirement in such a document carries acceptance criteria, which state the expected behavior in a form that can be tested. The skill accepts them in Given/When/Then format or as a checklist, and it gives advice on what they should cover and how they should be worded.

Coverage comes first. The write-spec skill asks for criteria that address the happy path, where everything goes as intended, along with error cases and edge cases. It also asks for negative test cases, which state what should NOT happen. A set of criteria that describes only the successful flow therefore falls short of the skill's advice.

The second concern is what a criterion describes. The skill wants each one to be specific about the expected behavior, not the implementation. One of its own checklist examples, "Failed SSO attempts show a clear error message", names an outcome that the user sees and says nothing about how the code produces it. Each criterion should also be independently testable, so that it can be verified on its own.

Word choice is the third concern. The skill names "fast", "user-friendly" and "intuitive" as ambiguous words to avoid. A writer who is tempted to use one of them is told to define concretely what it means.